**Reading eligibility lists from Rust (beta)**

Eligibility lists are addressed without any `user_profile_id`, starting from `/v1/user_profiles/eligibility_lists`. A `GET` on that path yields `Page<BetaEligibilityList>`. Adding `/{eligibility_list_id}` yields one `BetaEligibilityList`, and adding `/{eligibility_list_id}/content` yields the list's content as a `ByteStream`. In the Anthropic Rust SDK those three `GET` requests are `list(EligibilityListListParams)`, `retrieve(EligibilityListRetrieveParams)` and `download(EligibilityListDownloadParams)`, available on the beta client `client.beta().user_profiles().eligibility_lists()`.

```rust
// target is an EligibilityListDownloadParams
client.beta().user_profiles().eligibility_lists().download(target).await
// returns ByteStream
```